While chasing an intermittent crash, Carmen tails her server log in a second terminal and pastes suspicious lines into Claude Code every few minutes.

The `Monitor` tool removes the pasting. It runs a command in the background and feeds each output line back to Claude, so Claude can react mid-conversation to log entries, file changes, or polled status. Carmen asks Claude to watch the log, and they keep discussing the code while each new log line reaches Claude. The same approach works with a command that reports file changes or one that polls a deployment's status. `Monitor` can also open a WebSocket and treat each incoming message as an event, which helps if her service streams its status over a socket instead of writing it to a log file.